# Checklist: hooks before a Claude Desktop update

A hook runs a command on the developer's computer and can check Claude's tool calls. In Claude Desktop 19.56994.0 or later, the hooks and restrictions in the JSON on the Enterprise Admin Console's **Claude Code** page apply in Code sessions, even for developers who never sign in from Claude Code. Work through these items before developers update.

- **List the hooks already saved in the JSON.** They start to run in Code sessions after the update.
- **Find hooks with `onFailure` set to `block`.** Each one's program has to be on every computer that runs Claude Desktop. Where it is missing, Claude Code blocks every tool call that the hook matches.
- **Search for `allowManagedHooksOnly` and `disableAllHooks`.** In Code sessions, both also turn off hooks from plugins that you deliver through Claude Desktop. Under `allowManagedHooksOnly`, a plugin hook survives if you add it to the JSON.
- **Search for `disableSideloadFlags`.** If it is `true`, those plugins are absent when a Code session starts, and so are their hooks.
- **Identify computers with Claude Code managed settings**, such as a deployed `managed-settings.json`. Add `"parentSettingsBehavior": "merge"` there, or Code sessions ignore most of the console's JSON.
- **Check those managed settings for `allowManagedHooksOnly`.** When they set it to `true`, the JSON's hooks don't run in Code sessions on that computer, so the hooks belong in the managed settings as well.

A related check concerns signed-in terminals. If **Allow local MCP servers** is off on the **Connectors** page, Claude Code 2.1.335 or later doesn't start local (stdio) MCP servers from developers, projects, or plugins. A hook that checks calls through such a server stops checking.